**Faster procurement and consolidated billing**

Getting Claude Enterprise into teams' hands sooner depended partly on how it was purchased. Jamf, which manages and secures Apple devices for its customers, wanted quicker procurement cycles and billing consolidated in one place. To secure both, Anthropic's case study reports, the company chose to buy Claude Enterprise via AWS Marketplace.